"Where is the thing I send back?" asks a developer whose cycling app has Claude write year-long training plans. She turned on continuation, a plan stopped at `max_tokens`, and she has searched the text in `content` without finding any handle for picking it up again.

She is using Resumable Messages, the Claude API beta (header `resumption-2026-10-08`) in which a long response pauses and finishes in a later request. The handle is the resumption token, and it sits in `stop_details.resumption` on the paused response. That field has the type `available` and carries the token. With the Python SDK, `print(response.stop_details)` shows it.

The token stands for the incomplete block, here the half-written plan text. That is why her next request carries only the complete blocks and the token. A short response might have no token, because the feature is meant for long ones.